Asking a question about a PDF does not require a second message. A Go program calling the Claude API can encode the file, wrap it as a document block, and put the question right after it as a text block:

```go
b64 := base64.StdEncoding.EncodeToString(pdfBytes)

msg := anthropic.NewUserMessage(
    anthropic.NewDocumentBlock(anthropic.Base64PDFSourceParam{Data: b64}),
    anthropic.NewTextBlock("Which dates does this schedule list?"),
)
```

Both blocks are arguments to the same call of `anthropic.NewUserMessage` in the Anthropic Go SDK.